Pelanor's Claude-powered FinOps platform serves three groups inside its customers' organizations, according to Anthropic's case study. Through conversations with Claude about cloud spending, finance teams can attribute costs to specific business outcomes, engineers can see the real cost impact of their code, and executives can make informed decisions about infrastructure investments. The case study presents this as a move from manual analysis to instant understanding.